**Q: Age, performance status, life expectancy: what does the clinical-trial-protocol skill want for each?**

Each is a single inclusion criterion in Step 2 of Anthropic's clinical-trial-protocol skill, from the anthropics/healthcare repository.

The age criterion gives a range together with a rationale for the limits. The skill's example is "Age ≥18 years and ≤75 years".

The performance status criterion names a scale and a threshold. The skill offers two examples, "ECOG Performance Status 0-1" and "Karnofsky Performance Status ≥70%".

The life expectancy criterion appears only if applicable and sets a minimum, as in "Life expectancy ≥6 months per investigator judgment".

These quoted values are examples in the skill's instructions; what the instructions require is the range with its rationale, the named scale with its threshold, and the minimum where one applies.